**Easily confused names in the Claude Models API**

`GET /v1/models` and `GET /v1/models/{model_id}` return fields that describe what each Claude model accepts. Several names look alike and answer different questions.

**`capabilities.server_tools.code_execution` and `capabilities.code_execution`.** The first sits under `capabilities.server_tools`, added on October 6, 2026, to report whether a model accepts the web search and code execution tools. It answers "can I include the code execution tool?" The top-level field answers "can code call the other tools in my request?"

**`disabled` and `between_tools`.** Both are values of the `thinking` type:

```json
{"type": "disabled"}
```

```json
{"type": "between_tools"}
```

The first turns thinking off, and `capabilities.thinking.types.disabled`, added on October 5, 2026, reports whether a model accepts it. The second turns off up-front thinking, and `capabilities.thinking.types.between_tools` followed on October 15, 2026. The difference mattered when Claude Sonnet 5.5 launched on September 28, 2026: code written for Claude Sonnet 5 had to send `between_tools` instead of `disabled` to turn off up-front thinking, at `high` effort or below. The same launch tied thinking blocks to the model and the conversation.

**`line` and the model ID.** An ID such as `claude-sonnet-5-5` identifies one model. The `line` field, added on October 1, 2026, names the family that a model belongs to, so grouping needs no string parsing. Claude Opus 4.5 and Claude Opus 4.6 both report `opus`. A model that belongs to no line reports `null`.